**Q: I've run demos for years and usually walk through the whole product. I assume the Common Room call-prep skill preps a full feature tour too?**

It aims narrower than that. In the call-types guide of the Common Room plugin's call-prep skill, the goal of a Demo call is to show the product in the context of the prospect's specific needs, and the guide recommends highlighting 1-2 features chosen from the prospect's known activity. The prep behind that choice involves noting which features the prospect has already explored and which competitors are in their stack. The guide also says to identify the audience, meaning whether you face a technical evaluator or an economic buyer, and to match the depth of the demo accordingly.